# Worked Example: Printing Thinking and the Answer from Claude Opus 5.6 in Python

Suppose you want Claude Opus 5.6 to solve a multiplication through the Claude API, and you want to see a summary of its reasoning next to the result. The request uses adaptive thinking, the form of extended thinking that needs no fixed token budget. It is the recommended form on Opus 4.6+, Sonnet 4.6+ and Fable / Mythos 5/5.1/5.2.

```python
import anthropic

client = anthropic.Anthropic()

response = client.messages.create(
    model="claude-opus-5-6",
    max_tokens=16000,
    thinking={"type": "adaptive", "display": "summarized"},
    output_config={"effort": "high"},
    messages=[{"role": "user", "content": "What is 27 * 453?"}]
)

for block in response.content:
    if block.type == "thinking":
        print(f"Thinking: {block.thinking}")
    elif block.type == "text":
        print(f"Response: {block.text}")
```

**Step 1: opt in to readable thinking.** The key `"display": "summarized"` matters here. Without it, Opus 4.7+, Sonnet 5+, Fable 5/5.1/5.2 and Mythos 5/5.1/5.2 default to omitted display, and the thinking text comes back empty.

**Step 2: pick an effort.** The `effort` field inside `output_config` sets thinking depth on Claude Opus 5.6 and takes `low`, `medium`, `high`, `xhigh` or `max`. This example asks for `high`.

**Step 3: branch on block type.** A response's `content` is a list of blocks, and each kind stores its text under a different attribute. Blocks of type `"thinking"` use `block.thinking`, while blocks of type `"text"` use `block.text`. Checking `block.type` first ensures that the loop reads the right attribute and labels reasoning separately from the final answer.